"Set benchmarks for the progress that matters to you" is the last section of AI Fluency for Scientists (beta) on Claude Academy. It recommends building a personal benchmark, a repeatable way to measure whether AI is getting better at the tasks you care about. The reasoning is that new models come out often and their public scores say little about your own work. Your own benchmark tells you in minutes whether a new model is better at it.